A consultant is rebranding her practice. She wants one script that swaps her Zoom photo, replaces her old background images, adds a newly hired assistant and removes a scheduler who has left. Her developer asks whether that takes several permissions.

One is enough on paper. In the classic OAuth scopes reference of the Zoom plugin (anthropics/knowledge-work-plugins), the scope `user:write`, a named permission described as "View and manage your user information", lists all four areas. For assistants it has Add assistants, Delete a user assistant and Delete user assistants. For schedulers it has Delete a scheduler and Delete user schedulers. Profile pictures are handled by Upload a user's profile picture and Delete a user's profile picture, and backgrounds by Upload Virtual Background files and Delete Virtual Background files.